# Design note: who can reach a Claude Code session's inbox

Cross-session messaging in Claude Code gives each messaging-enabled session a local endpoint, the inbox socket, where other sessions on the machine deliver messages. Sessions started in bare mode have none. The endpoint is a named pipe on native Windows and a Unix domain socket on macOS and Linux, including Linux inside WSL 2.

**Other users are kept out.** Each platform does this differently. macOS and Linux restrict the socket to your operating-system user. Native Windows makes every connection authenticate first with a key that only your operating-system user can read. In both cases, another person's sessions on a shared machine can't deliver to your inbox.

**The socket's directory is checked.** On macOS and Linux, a directory that Claude Code can't accept, for instance one belonging to another user, is refused, and the private per-user directory `/tmp/cc-socks-<uid>` is used in its place. If every directory is refused, the session runs without an inbox. You see a notice, `/status` reports `unavailable` plus the reason in its `Peer address` row, and the full refusal goes to the `--debug` log.

**Agent SDK apps can refuse some senders.** From Claude Code v2.1.349, an app that sets `CLAUDE_CONFIG_DIR` and excludes the `user` setting source can have messages refused when they come from sessions whose config directory differs from the app's. On macOS or Linux, setting `crossSessionInbound` (the setting for incoming messages) to `accept` in the SDK's `settings` option lets them in. Use that value only when the sessions able to message the app are ones you trust.